# Contributor briefing: what a reply to a claude-cookbooks issue may say

Anthropic's claude-cookbooks repository on GitHub includes a command, `.claude/commands/review-issue.md`, that has Claude draft responses to issues for the user running it to approve. Its guidelines call for replies that thank contributors for their engagement and stay professional, friendly and concise. Its example templates show what bug reporters and proposal authors may be asked.

**After a bug report.** The example Bug Report Response deals with a broken link. It thanks the reporter, confirms the problem and invites a PR (pull request):

```
Hi @username, thanks for the detailed report!

I can confirm the link is broken. Would you be open to submitting a PR to fix this? If so, please ensure you use [signed commits](https://docs.github.com/en/authentication/managing-commit-signature-verification/signing-commits).

If you'd prefer not to submit a PR, no worries - we'll get this fixed.
```

Submitting the PR is optional, because the maintainers say they will get the problem fixed if the reporter would rather not. A reporter who does submit one is asked to use signed commits, and the link leads to GitHub's documentation on signing them.

**After a proposal that is declined.** The example Proposal Decline Response asks the author to think about three things. The first is which specific Claude API features the proposal showcases. The second is how it is differentiated from existing documentation. The third is whether users can run it self-contained, without external dependencies. According to the template, the maintainers would be happy to reconsider a proposal reframed around those questions.